**`client.beta.sessions.events.list` (Claude Managed Agents, Python SDK)**

The `client.beta.sessions.events.list` method retrieves the full event history of a session in Claude Managed Agents, which is in beta. It takes the session's ID, and the returned object holds the events in its `data` attribute. Each event carries fields such as `type`, a string like `agent.message`, and `processed_at`. This Python loop prints both fields for every event in `data`:

```python
events = client.beta.sessions.events.list(session.id)
for event in events.data:
    print(f"[{event.type}] {event.processed_at}")
```